Rosa manages hiring for a mid-sized logistics firm, and her last three new coordinators looked perfect on paper but struggled in their first month. She wants to watch applicants handle the actual work before she makes an offer, without throwing out resumes entirely.

Skillfully offers that approach. It is a small recruiting company based in North America, and Anthropic profiled it in a Claude Platform case study. Skillfully uses Claude to power job simulations: interactive, realistic workplace scenarios in which a candidate demonstrates an ability directly. The simulations sit alongside conventional resumes as a complement, so Rosa would still read applications but could also see how people perform. Skillfully describes the goal as skills-driven hiring that is more equitable and more effective for both employers and job seekers.